**We're about to accept scans from a second vendor. Our code already shrinks images for Claude, so the coordinates are safe, right?**

Only while every image still arrives at a size the model accepts unchanged. Pre-resizing protects you for as long as the pipeline keeps producing correct dimensions. Adding an image source can break that, and so can moving to a Claude model on a different resolution tier. Server-side resizing then resumes quietly, and the pixel coordinates Claude returns describe the resized image, not the one you hold.

Add a tripwire to each image block whose coordinates you use in a Messages request:

```json
{
  "type": "image",
  "source": { "type": "base64", "media_type": "image/png", "data": "..." },
  "transformations": { "oversized_image": "error" }
}
```

A vendor scan that would have been resized now fails with a 400 `invalid_request_error`, so the drift becomes visible.